**We're on Claude Platform on AWS. I heard Managed Agents is only on the Claude API. True?**

That's mistaken. Claude Managed Agents is supported on two platforms, the Claude API and Claude Platform on AWS, and its status is beta on each of them. Neither platform has it out of beta.

The beta header for Managed Agents is:

```
managed-agents-2026-04-01
```

Copy the value exactly, including the date suffix `2026-04-01`. Inspecting sessions and tracking their `usage` totals are part of Managed Agents, so they share the same beta status and the same header value.